**Q: Planning to add retries to my fork of the Chat SDK × Managed Agents quickstart. Could the same message kick off two research turns?**

A: It could. The Chat SDK's message deduplication, which filters repeat deliveries of a message ID, lives in `createMemoryState()` in `src/bot.ts`, and that state is per-instance. Duplicate deliveries of the same message ID could each start a turn. The demo's browser page uses `useChat`, which sends each message once, so the issue matters when you add retries or a second chat surface. The fix is `createRedisState()`.